**Installing the Anthropic Python SDK for OpenTelemetry**

The `anthropic` package is the Anthropic Python SDK. OpenTelemetry setup starts by installing or upgrading it to the latest version:

```bash
pip install --upgrade anthropic
```

Applications that don't use the OpenTelemetry SDK yet need one more package, which provides that SDK with a console exporter for printing spans (records of traced operations):

```bash
pip install opentelemetry-sdk
```